**How specific an Action should be**

Actions, the one-click operations in the chat of the Claude Agent SDK email-agent demo, are meant to be precise and rich in context. Two good examples are "Send payment reminder to ACME Corp for Invoice #2024-001 (15 days overdue)" and "Archive newsletters from TechCrunch, Morning Brew, and Hacker News older than 30 days". Each states who or what is affected and under which condition. "Send email" and "Archive emails" are too generic and should be avoided.